**Does it matter which environment I select in the Start session dialog on self-hosted Claude Managed Agents? I figured the server itself executes `bash`.**

It matters, because that assumption is off. On self-hosted Claude Managed Agents, a blank agent's built-in tools, `bash` among them, run on a worker. When you start a session in the console on your server, choose an environment that a worker is polling.

If the environment has no worker, the agent's first tool call waits until a worker runs it. An administrator can tell you which environments have workers by looking at an environment's **Workers** tab in the console.